**When a Haiku executor skips the advisor on its first turn**

Suppose a Messages API request gives a Haiku model the beta advisor tool (type `advisor_20260301`), so that this executor can ask a stronger advisor model for strategic guidance, and the first assistant turn ends with no advisor call. The remedy for this under-calling is to add one more user message, holding a brief reminder, ahead of assistant turn two. Anthropic calls the technique the mid-conversation nudge.